Some teams at Farid's company want Claude Enterprise, while others still need Claude Desktop on the cloud provider. Farid wants each person to choose at sign-in.

Claude Desktop's migration offers a switching option. Farid keeps the cloud provider keys (such as those starting with `inference` or `bootstrap`) and `deploymentOrganizationUuid`. They must sit in the same `HKEY_LOCAL_MACHINE` policy or configuration profile as `importThirdPartyHistoryIntoOrgUUID`, the key holding his organization ID, because on Windows Claude reads one policy location.

He confirms that `disableDeploymentModeChooser` isn't set in the policy or profile or by a bootstrap server, and that `deploymentMode` is unset or `any`. The welcome screen then shows **Or sign in with Claude.ai**.

His cloud provider settings still apply whenever someone works with the cloud provider. In both modes, Claude uses some of the same folders on the computer.